Friday afternoons are the only time a catering company's owner has for sales calls. He figures the more names he can get, the better, and imagines a spreadsheet of every office within driving distance.

The lead-finder skill in Anthropic's Small Business plugin steers Claude away from that. Its bad example is scraping every company in the category within 50 miles and delivering 512 rows. A list that size hands the qualification work back to the owner, which is the work he was trying to hand off. He opens it, cannot tell where to start, and never opens it again.

The skill instead tells Claude to deliver forty to sixty rows, each with a reason to call, sorted by score, and to say what was cut and why:

```
47 companies met the bar; 61 more were found and cut for weak fit.
```